`"type": "bundle_domain"` marks the object that describes a Claude Tag domain entry, a Bundle's rule for allowing or blocking hosts. Creating an allow entry with only `match={"hosts": ["status.example.com"]}` returns one, with defaults added under `match`:

```json
{
  "type": "bundle_domain",
  "id": "apr_01Tk7mWb4XcQ9dF2yLs8Vn3e",
  "bundle_id": "capp_011CZkZjLP1cWxj5EtMmdgbq",
  "match": {
    "hosts": ["status.example.com"],
    "ports": [443],
    "methods": ["GET", "HEAD", "OPTIONS"],
    "path_patterns": null,
    "condition": null
  },
  "action": { "type": "allow" },
  "read_only": false,
  "created_at": "2026-12-16T10:12:45Z",
  "updated_at": "2026-12-16T10:12:45Z"
}
```

The `id` carries the `apr_` prefix. This response comes from the Claude Tag API, a beta that only Claude Enterprise organizations can use.